**Does turning on HIPAA readiness or zero data retention change which sessions the Compliance API returns?**

Both settings narrow coverage, in different ways.

With HIPAA readiness enabled, an organization's local session data (from sessions that users run on their machines or in Claude add-ins) is limited to two products, Cowork and Claude Code. That data is stored for 30 days. Local sessions from other Claude apps and add-ins are not available to such an organization.

Zero data retention works per session: any session for which it is in effect is excluded from the Compliance API's session transcripts. If local sessions seem to be missing, or you find nothing older than 30 days, check whether either setting applies.